Users of Claude Models on Google Cloud (Anthropic managed) or Claude Platform on AWS begin with their platform's setup steps and then adjust Anthropic's getting-started examples for Claude Managed Agents (beta), because those examples target the Claude API. For a developer calling the Claude API, step one is different: sign up at https://platform.claude.com/, or sign in if already registered, for a Claude Console account.